**`Pathname` inside `Anthropic::FilePart`**

`Pathname`, loaded with `require "pathname"`, is how a file on disk is identified when uploading to the Claude Files API from the Anthropic Ruby SDK. The `Pathname` goes inside `Anthropic::FilePart.new` along with a `content_type`, and the result becomes the `file:` argument of `client.files.upload`:

```ruby
require "pathname"

file = client.files.upload(
  file: Anthropic::FilePart.new(Pathname("report.pdf"), content_type: "application/pdf")
)
```

This call needs SDK 1.64.0 or later and carries no beta header, since the Files API is out of beta.